Ingrid, a private equity analyst, wants her what-if grid to show as much downside as upside around her central estimate. For the discounted cash flow models Claude builds, Anthropic's dcf-model skill (anthropics/financial-services repository) fixes the axes with one rule:

```
axis_values = [base - 2*step, base - step, base, base + step, base + 2*step]
```

The values are symmetric around the base case, and the odd count of five guarantees a center cell. In the skill's illustration, the base WACC (weighted average cost of capital, the discount rate) is 9.0% and base terminal growth is 3.0%. With steps of 0.5 points, the WACC rows are 8.0%, 8.5%, 9.0%, 9.5% and 10.0%, and the terminal growth columns are 2.0%, 2.5%, 3.0%, 3.5% and 4.0%. The middle row and middle column hold the base values.